**cognee-standup**

`cognee-standup` is a component of the Cognee Memory plugin for Claude Code that builds a standup or status update, organized per project, from the coding-agent sessions Cognee recorded. It draws on prompts, tool calls, edited files and what was left open. Its description sets a condition: use it only when the user explicitly asks for one.